**Q: We can't overhaul our whole lifecycle at once. I figured we'd have to fix planning first and work forward, but deployment is our real pain. Can we jump there?**

Yes. The plays in Claude Academy's AI-native SDLC (software development lifecycle) playbook are modular, and organizations can prioritize transforming different stages at different times according to their own needs. Nothing forces you to begin with Plan just because it is listed first among the six stages. The thing to check is the individual play's "Prerequisites," where it names its dependencies. For your case, the Deploy play "Hooks as approval gates" has no prerequisites, so it is available as an opening move without any earlier work in Plan, Design, Build or Test.